A law student picked the first voice offered when starting a spoken conversation with Claude, and now would like a different one that talks a little slower during revision sessions. Claude's voice mode offers several voices, with each language having its own, and the choice made at first start can be changed later. On the phone, the student taps the gear in the top right corner while in voice mode, then chooses a voice and a speed. On iPhone, the gear is at the bottom left in some chats. On the web and Claude Desktop, the path is Settings > Capabilities, scrolling down to Voice settings; if Voice isn't there, it is under Settings > General. Clicking an option there plays a preview, and clicking it again stops the preview.